**Troubleshooting a Claude Enterprise rollout: spend and stalled decisions**

The fixes below refer to Pluto, the example company in Claude Academy's Claude Enterprise deployment course.

**Members are paused by spend caps.** Compare each group cap with the group's typical usage. Caps sized to typical usage keep members working instead of paused, so adoption isn't throttled. Pluto sizes its group caps this way, under an organization ceiling and with a mid-range default model.

**A few members run far above their group.** Pluto handled this with per-member overrides, added after the first usage review for the handful of Platform engineers running well above their group.

**Spend keeps climbing.** Pluto reviews spend caps and requests monthly. When spend climbs, that review should move the settings, not just the caps.

**A decision has an owner but is not moving.** An owner's name alone is not a plan. Write down what is blocking the decision, what it takes to unblock it, and a decide-by date. Rollouts stall at open items that carry none of these.

**A decision is hard to justify.** Trace it back to the organization's written rollout objective. Pluto's objective is weekly active usage in every business unit by the end of the quarter, without a single security escalation from Payments & Trust, its regulated function, and each of its answers ties to that goal. A decision that is difficult to explain deserves a second look before it is shared with stakeholders.